A housing charity has paid full price for a Claude Team plan for months. Its office assistant, Theo, recently completed nonprofit verification and was approved, yet the next invoice shows the same amount.

Nothing is broken. With Claude for nonprofits, approval by itself doesn't reduce the price of an existing full-priced account. On a Team plan, an owner has to apply nonprofit pricing as a separate step, and must do so while signed in with the email address that was used for verification.

Theo verified with his own address but isn't an owner. The charity therefore makes Theo an owner first, and he then signs in with that address and applies nonprofit pricing. An organization on a full-priced Enterprise plan contacts Anthropic's support team instead, and support also helps Team customers who get stuck.